`cache_miss_reason: null` inside the `diagnostics` field of a Claude Messages API response marks a cache diagnostics comparison that was still running when the response went out. It does not say the request matched the previous one, and it should not be weighed against `usage.cache_read_input_tokens`. Look at the next turn's result instead. The pending state appears as:

```json
{ "diagnostics": { "cache_miss_reason": null } }
```